Lokalise is a localization platform, meaning software that helps global software teams deliver their content in multiple languages. The company was founded in Europe, and its platform combines three things: automation, AI orchestration and collaboration. According to the Lokalise case study on claude.com, the company uses Claude, accessed through the Claude Platform, to power its AI translation engine.